Last season, a sports retailer's social media manager booked every publishing slot for two months. When a local team made an unexpected playoff run, she had nowhere to put a timely post without bumping planned work. She wants to know how much room to leave this time.

The campaign-plan skill in Anthropic's marketing plugin gives a figure. The last step of its six-step calendar planning process, "Build in flexibility," says to "leave 20% of calendar slots open for reactive or opportunistic content." The open slots exist for material that responds to events or takes up an opportunity as it appears.

On a calendar with 40 slots, that means scheduling 32 and holding 8 empty. The skill, which produces a campaign brief with a week-by-week content calendar, runs with `/campaign-plan` in Cowork, Anthropic's agentic desktop application, and the plugin also works in Claude Code.